**Finding out what Claude can reach from a channel**

Jonas, a product designer, wants usage numbers for a feature he shipped last month. He joined the team's Slack channel long after it was set up, and he cannot tell whether Claude can reach the company's analytics database from there.

Claude Tag can report this directly. Jonas posts the following message in the channel:

```text
@Claude what can you access from this channel?
```

This is how a user checks which connections a Slack channel has. For charts of warehouse metrics, Jonas is looking for a data warehouse connection, such as BigQuery or Snowflake, because that connection runs the queries behind each chart. If the channel lacks it, an admin can add the missing connection, so his next step would be to ask an admin.